A paralegal is handed forty vendor agreements and asked which ones look risky. Reading them one at a time and building a spreadsheet by hand would take days, and each entry would still need checking against the original wording.

The tabular review artifact in Claude for legal teams is built for this. A legal artifact is a ready-made, editable template. The paralegal attaches the set of agreements, and Claude lays them out with one row per agreement and questions worth asking across the top. Every answer links to the exact passage it came from, so she can check it against the text, and risky answers are flagged. When her supervisor thinks of something else to ask, she adds a new column, which asks that question about every agreement in the set.